**Promptable offerings: who receives EFS**

The promptable classification restricts Enterprise Frontier Safeguards (EFS) to eligible end customers. An end customer is one of your own customers to whom you offer EFS through an offering built on Claude. Timing is part of the requirement: each one has to be eligible when you first serve them. The offering's remaining end customers aren't shut out. You can still serve them, but under standard data retention and human review, not with EFS.